**I was browsing Anthropic's oncall-kit repo on GitHub and found a thread called INC-2032 about a frozen queue. Is that a real Anthropic outage they published?**

No. The file `test-fixtures/corpus/threads/INC-2032.md` in `anthropics/oncall-kit` is made-up sample data, and its heading says so: "INC-2032 — 2026-06-29 (FICTIONAL — test fixture)". It belongs to a test-fixture corpus of incident threads kept under `test-fixtures/corpus/threads/`.

Everything inside the thread is invented: the `mq-stall` alert at 22:38, the responder Priya Shah, the root cause ("queue frozen: stale lease after coordinator deploy"), and the fix ("cleared lease"). None of it describes a real event or a real person, so it should not be cited as an actual incident.